Elena runs a policy research group and worries that a single analyst's draft might go out with weak reasoning. She would like a second pair of eyes on every brief, and she'd like to watch that review happen.

The Chat SDK × Claude Managed Agents quickstart (anthropics/claude-quickstarts) suggests a multiagent red-team pass as an extension. A second reviewer agent with no tools is added to the analyst's roster and critiques every draft brief in a session thread:

```
multiagent: {type: "coordinator", agents: [...]}
```

The handoffs show up as events, `session.thread_created` and `agent.thread_message_sent/received`. They arrive on the same stream that the bridge (the code connecting the chat to the session) already reads, so they can feed the live activity feed Elena watches. The project says to pull exact shapes from the `/claude-api` skill's `shared/managed-agents-*.md` docs.